**What did the Code with Claude San Francisco session on Amazon Bedrock actually cover? I saw it on the schedule but only caught the title.**

The session was called "From Code to Orchestration: Building with Claude in Amazon Bedrock," and its description set out three steps for attendees over 45 minutes. First, they would stand up Claude Code in Amazon Bedrock. Second, they would teach Claude Code their team's conventions with CLAUDE.md. Third, they would take their everyday workflows and turn them into reusable agent skills. The description put it this way: "In 45 minutes you'll stand up Claude Code in Amazon Bedrock, teach it your team's conventions with CLAUDE.md, and turn your everyday workflows into reusable agent skills."